A front-end developer is asked to let users jump to any ticket, project or teammate from one box without hunting through menus. The global search in the Canopy build plan specifies this behavior precisely. The plan, `prompts/canopy/BUILD_PLAN.md` in Anthropic's archived repository anthropics/riv2025-long-horizon-coding-agent-demo, describes a JIRA-like app for an autonomous coding agent to build.

Cmd+K opens a search modal. It searches as the user types, debounced 200ms, so the search waits for a short pause in typing. Results are grouped into Issues, Projects and People, and matched text is highlighted. For more exact lookups, advanced search offers a JQL-like query input with a syntax help tooltip. A query can be saved as a filter, and recent searches are listed.